Before adding automatic backup models to a podcast show-notes generator, its maintainer goes through the Python code and asks which of her Claude calls would be covered.

The feature she is adding, client-side fallback, retries a refused request on another model from inside the SDK. It is in beta, and its middleware (code that runs around each request) handles calls to the SDK's beta Messages methods. In Python, that means `client.beta.messages.create` for a complete response and `client.beta.messages.stream` for a streamed one. She should send the requests that need a backup through those methods:

```python
from anthropic import Anthropic, BetaRefusalFallbackMiddleware

client = Anthropic(
    middleware=[BetaRefusalFallbackMiddleware([{"model": "claude-opus-4-8"}])],
)

response = client.beta.messages.create(
    model="claude-opus-5-5",
    max_tokens=1024,
    messages=[{"role": "user", "content": "Write show notes for this episode outline."}],
)
```